# Briefing: Three Parameter Rules for TestDino Release Tools

**Scope.** The testdino-releases skill, part of the TestDino plugin in the anthropics/claude-plugins-community repository on GitHub, applies when someone wants to browse, inspect, create or update the releases (milestones) of a TestDino project. Its tools are `list_releases`, `get_release`, `create_release` and `update_release`. Under the heading "Important details", the skill gives one rule each for three parameters, and the three rules differ in how strict they are.

**`releaseId` has two accepted forms.** This parameter identifies a release. It accepts the internal ID, and it also accepts a counter-style ID like `MS-12`. The skill states no preference between them.

**`type` has two accepted forms and a recommendation.** A value for `type` may be given in display form or in canonical form. Both are accepted, but the skill's wording is that "canonical lowercase values are safest." This is advice about which form to prefer, since the display form remains allowed.

**`linkedIssues` has one required form.** For create and update operations, meaning calls to `create_release` and `update_release`, the value of `linkedIssues` must be sent as a JSON array. The skill uses the word "must" for this parameter alone.

**Summary of strictness.** The `releaseId` rule leaves a free choice between an internal ID and a counter-style ID. The `type` rule allows either form while naming canonical lowercase values as the safest. The `linkedIssues` rule is a requirement that holds whenever a release is created or updated with that parameter.